An engineer's unattended agent connects to a protected MCP server. The command returns success at once, nothing is signed in yet, and the agent keeps retrying the connection.

Those retries should be removed. In `mcpdo`, the experimental MCP Inspector connection client, `connect` exits `0` immediately with `pendingAuth: true` and an `authUrl` when three conditions hold: a browser sign-in is required, neither stdin nor stderr is a TTY, and `MCP_AUTO_OPEN_ENABLED` is not forced on. The agent should hand the `authUrl` to the person who will sign in. After that sign-in, the next real command completes the connection, and until then `connections/list` shows `pendingAuthSignedIn`:

```bash
mcpdo connections/list
mcpdo @my-server tools/list
```

Reconnecting is not the fix for a pending sign-in.